**Q: Once a custom connector is working in Claude for Manufacturing, what gets written down about it?**

The plugin's custom-connector skill has Claude record four things, each concretely and not as a general capability claim:

1. **What it reaches:** the specific entities and fields. A broad label such as "NetSuite data" isn't enough.
2. **What it cannot do:** the boundary of the connector.
3. **How it refreshes:** how current its data is kept.
4. **Which skills it now unblocks:** each named specifically, so the person who requested the connector can see the actual payoff.

The skill, part of Anthropic's Claude for Manufacturing plugin, calls this step registering what was built.